# Worked example: tracing an L-shaped path in a drawing program

Claude Opus 5.5 is operating a drawing application through the Claude API's computer use toolset (`computer_toolset_20260801`). Each action below shows the member tool's `name` and `input`; every full `tool_use` block also carries `"toolset_name": "computer"`.

**A straight stroke** takes a single call. `left_click_drag` presses at `start_coordinate`, travels to `coordinate` and lets go:

```json
{ "name": "left_click_drag",
  "input": { "start_coordinate": [200, 300], "coordinate": [600, 300] } }
```

**A stroke with a corner** is something two points can't describe, so it is assembled from parts:

1. `mouse_move` with `{"coordinate": [200, 300]}` places the pointer without clicking.
2. `left_mouse_down` with `{}` presses the left button there.
3. `mouse_move` to `[600, 300]`, then to `[600, 500]`, follows the path.
4. `left_mouse_up` with `{}` releases the button.

The two button members accept no position and act at the cursor, which is why step 1 comes first. `screenshot` and `cursor_position` also take `{}`, and they return the full display as an image and the cursor's `[x, y]` as text.

**A context menu at the endpoint** needs only `right_click` with no `coordinate`. All five click members (`left_click`, `right_click`, `middle_click`, `double_click`, `triple_click`) treat `coordinate` as optional and fall back to the cursor's position, and `scroll` does likewise.

**Extending a selection** uses the other optional click parameter, `text`, which names modifier keys. `left_click` with `{"coordinate": [500, 300], "text": "shift"}` is a shift+click. Accepted values are `shift`, `ctrl`, `alt`, `super` (Command or Windows key) and combinations such as `ctrl+shift`. They stay down only during that action, whereas `hold_key` holds a key for a set duration. `left_click_drag` and `scroll` accept the same `text`.